A study app turns a textbook chapter into a summary and a quiz. Its script reads and encodes the same PDF again for each task, then calls Claude separately each time.

With the Message Batches API, which accepts many requests in one submission, the developer can encode the chapter to base64 once. That data goes into a `document` block in every batch request, while each request gets its own `custom_id` label and its own prompt. In the Python SDK:

```python
import base64
import anthropic

with open("chapter.pdf", "rb") as f:
    pdf_data = base64.standard_b64encode(f.read()).decode("utf-8")

prompts = {
    "summary": "Summarize this chapter.",
    "quiz": "Write five quiz questions.",
}

client = anthropic.Anthropic()
message_batch = client.messages.batches.create(
    requests=[
        {
            "custom_id": name,
            "params": {
                "model": "claude-opus-5-6",
                "max_tokens": 1024,
                "messages": [{
                    "role": "user",
                    "content": [
                        {
                            "type": "document",
                            "source": {
                                "type": "base64",
                                "media_type": "application/pdf",
                                "data": pdf_data,
                            },
                        },
                        {"type": "text", "text": prompt},
                    ],
                }],
            },
        }
        for name, prompt in prompts.items()
    ]
)
```

One encoding step serves both questions, and a third task needs only another prompt.